Service-run memory tools, with no mounted sandbox directory, are how an agent reaches persistent memory on one of the four platforms that offer Claude Managed Agents memory stores in beta. That same platform leaves out the memory-specific header `agent-memory-2026-07-22` and expects `managed-agents-2026-04-01` on store requests. Both traits belong to Amazon Bedrock. A developer bringing an agent there should change the header on store calls, drop any assumption that the store shows up as a folder, and follow AWS's documentation for setup.